**We haven't chosen a platform yet, but we want Managed Agents with quicker output. What are our options?**

Two platforms list fast mode, Claude's option for higher output tokens per second, for Managed Agents:

| Platform | Model | Status |
| --- | --- | --- |
| Claude API | Claude Opus 5.5 | Available |
| Claude API | Claude Opus 5 | Research preview |
| Claude Models on Google Cloud (Anthropic managed) | Claude Opus 5.6 | Available |
| Claude Models on Google Cloud (Anthropic managed) | Claude Opus 5.5 | Available |

Claude Models on Google Cloud (Google managed) and Microsoft Foundry list fast mode for the Messages API only, so they don't fit this requirement. On either qualifying platform, set `speed: "fast"` on the agent's model object. Claude Opus 5 also requires access through your account manager.